**Q: We feed huge document sets to an agent that drafts client memos. Does Claude Opus 4.8 charge extra for long prompts, and is it any better than 4.7 for this?**

There's no surcharge: Claude Opus 4.8 offers its 1M context window at standard API pricing, with no long-context premium.

On fit, Opus 4.8 is the most capable model in the Opus 4 series, and its writing is clearer and warmer, which is relevant to memos. It shares a profile with the older Claude Opus 4.7: both are highly autonomous and strong on long-horizon agentic work, knowledge work and memory. Opus 4.7 also has a 1M context window and counts vision among its strengths.